A cleanup job for Claude Managed Agents that retires a test agent needs that agent's ID, which the application stored when the agent was created. Passing the ID is enough to archive the agent, and the response reports the moment of archiving through `archivedAt()`. In the Java SDK the beta call that does this is `client.beta().agents().archive(agent.id())`.

```java
var archived = client.beta().agents().archive(agent.id());
var archivedAt = archived.archivedAt().orElseThrow();
System.out.println("Archived at: " + archivedAt);
```